# Review comments on a Claude Tag setup runbook

A teammate drafted notes for connecting two remote MCP servers to Claude Tag. Each quoted line is followed by the reviewer's comment.

> Server A, fixed headers: set the header name to `Bearer` and paste the token.

`Bearer` is the prefix, not the name. In the **Fixed headers** form, the header name is `Authorization`, the prefix is `Bearer`, and the last field holds the token itself.

> Server B uses OAuth 2.0 client credentials. Commit an `.mcp.json` to the app repository so Claude finds the server when it clones.

Claude won't find it there, because an `.mcp.json` in a cloned repository isn't loaded. Add a plugin whose `.mcp.json` points at the server URL, taken from our organization's library or skills repository, wherever the server should be available. The plugin tells Claude that the server exists and how to call it.

> Once Claude knows the URL, Server B is finished.

A second step is missing. Add a custom connector for the server's host where the plugin applies, with the **OAuth 2.0 client credentials** type and **Allowed websites** set to the host, such as `your-mcp-host.example.com`. That credential lets the call leave Claude's sandbox with auth attached.

> To test, reply in any thread and see whether Claude answers.

Tighten this. Use a new thread, in a channel where the connector applies, and ask for a small read against the API, substituting the real host:

```text
@Claude can you reach api.example.com? Try a GET on /health.
```

Then open the service's own audit log and confirm that the call landed under our service account.